Kapture Browser Automation is a browser-control plugin in the Claude marketplace, and several of its key features concern getting information out of a web page. Screenshots can cover a page or only a specific element. The plugin extracts content from the DOM (Document Object Model) and queries elements, and it monitors console logs in real time.